Which secrets does the deploy pipeline need? A menu digitizing service for restaurants uses Claude through Google Cloud for one product line and through AWS for another, and its platform engineer is listing what each Terraform job must be given.

In the Anthropic Terraform provider, the `platform` argument of the provider block decides where credentials come from:

* `"google_cloud"`, for Claude Models on Google Cloud (Anthropic managed), uses Application Default Credentials. The account behind them needs an IAM role on the project.
* `"aws"`, for Claude Platform on AWS, signs requests with AWS credentials.
* `"bedrock"`, for Claude Managed Agents on Amazon Bedrock, signs requests with AWS credentials too.

For both AWS-based values, the credentials come from the default AWS credential provider chain or from the profile named in `aws_profile`, and they must belong to the account in `aws_account_id`. Bedrock jobs also need `AWS_BEARER_TOKEN_BEDROCK` unset.